An investment firm running AI agents faces three questions: when an agent can be trusted with more, which model should handle a given task, and whether a newly released model is ready to adopt. One tool answers all three, and the tests already in use are reused for the new-model question. According to Anthropic's guide "The AI investment firm," that tool is evals, meaning tests made from the team's real work and scored.